A designer at a small studio spends her day in Figma and Canva and keeps project notes in Notion. She wonders whether the companies behind those tools have already packaged workflows for Claude, and where she would find them.

The place to look is the Claude skills directory at claude.com/connectors. Skills teach Claude repeatable workflows, and the directory gathers skills built by Anthropic's partners. When Anthropic announced it on December 18, 2025, the named partners were Notion, Canva, Figma and Atlassian, along with others, and Anthropic described it as a growing collection. In the Claude apps, the designer browses the directory and enables what she wants in Settings > Capabilities > Skills. Code Execution and File Creation must be enabled for skills to work.